A plugin hook in Claude Code may need to know two things about a permission check: whether it came from a subagent or the main session, and what approval the organization requires for the tool. Release 2.1.290 supplied both. The organization's required approval is named in the question and verdict a mod's `tool.check` hook reads, in a field called `ceiling`. The subagent-versus-main-session distinction comes from a field on the `tool.check` event named `agentId`.